**Q: We signed up to share our Claude Code sessions with Anthropic a while back. If we quit now, everything we sent gets wiped right away, correct?**

Not correct. Your organization can leave the Development Partner Program, Anthropic's voluntary program for sharing Claude Code sessions, at any time you choose. Leaving does not trigger immediate removal of what you already shared, though. Data that your organization provided before leaving is still stored for up to two years. The data in question is your Claude Code input and output tokens from the first-party Claude API, which is the only data provided under the program. On a prepaid billing account, an authorized admin leaves from Settings > Privacy controls in Claude Console.